**Who do I talk to about running Claude Managed Agents on our own servers?**

*My manager asked me to evaluate the self-hosted version of Claude Managed Agents. I expected to sign up for it on my own. Is that how it works?*

You request access to self-hosted Claude Managed Agents by contacting your Anthropic account team, so that team is where to send the request.

Check first whether you need to ask at all. Your company may have a Claude Console organization that already has access. If you belong to one, sign in to the Claude Console at https://platform.claude.com and switch to that organization.